No one has enough time to read and synthesize all the scientific literature, so even if every piece of information needed to understand biology existed, we wouldn't necessarily know it. That argument comes from Sam Rodriques, who had run into information overload in biological research himself, as had Andrew White. Convinced that only AI could scale the processing of scientific knowledge past what humans can manage, the two started FutureHouse, where Rodriques is Co-Founder and CEO.